`starter/` and `solution/` are the two Next.js apps in Anthropic's Deal Desk workshop on Claude Managed Agents. They are identical apart from whether the route handlers in `app/api/` are filled in. In `starter/`, the app participants build, the UI, event reducer and provisioning are done, while the API route handlers are stubbed with TODOs. `solution/` is the finished reference. This command compares them:

```bash
diff -ru starter/app/api solution/app/api
```